**Reference card: one tool setting, several spellings**

Developers who configure Claude Managed Agents (beta) from more than one language meet the same settings of the built-in toolset, `agent_toolset_20260401`, under different identifiers.

| Setting | JSON and Python | Java, PHP | C#, Go |
| --- | --- | --- | --- |
| Per-tool overrides | `configs` | `configs` | `Configs` |
| Tool identifier | `name` | `name` | `Name` |
| Optional type field | `type` | `type` | `Type` |
| Permission policy | `permission_policy` | `permissionPolicy` | `PermissionPolicy` |

The overrides array exists to disable particular tools or change their settings. Its entries are matched by tool name, for instance `bash` or `web_fetch`, and the optional type field holds that same name. The permission policy is set per entry. It determines whether calls to that tool proceed with no confirmation, need confirmation, or are sent to the server, which evaluates each call.

Here is the Python SDK form for turning off one tool:

```python
agent = client.beta.agents.create(
    name="Coding Assistant",
    model="claude-opus-5-6",
    tools=[
        {
            "type": "agent_toolset_20260401",
            "configs": [{"name": "web_fetch", "enabled": False}],
        },
    ],
)
```

The Terraform provider changes the structure as well as the spelling. The toolset and the tool become keys, replacing the `type` and `name` fields, and the whole entry sits in the `tools` argument of an `anthropic_beta_agent` resource:

```hcl
tools = [
  {
    agent_toolset_20260401 = {
      configs = [
        { web_fetch = { enabled = false } },
      ]
    }
  },
]
```

Both snippets leave the other seven built-in tools enabled.